**When a new model comes out with higher public scores, can't I assume it will be better for my research?**

Not safely. The Claude Academy course AI Fluency for Scientists (beta) points out that new models come out often and that their public scores say little about your own work. Its section "Set benchmarks for the progress that matters to you" gives you a repeatable way to measure whether AI is getting better at the tasks you care about. It also has you decide in advance what you will do when that happens. You end up with your own benchmark, so when a new model is released you can tell in minutes whether it is better at your work.